**Troubleshooting: skills-directory plugins stop loading in Claude Code after an allowlist is set**

**Symptom.** An administrator adds `strictKnownMarketplaces`, the allowlist of plugin marketplace sources, and skills-directory plugins no longer load in Claude Code.

**Typical configuration.** The allowlist, like the blocklist `blockedMarketplaces`, is an array of source objects. This one admits one GitHub owner and one internal host:

```json
{
  "strictKnownMarketplaces": [
    { "source": "github", "repo": "your-org/*" },
    { "source": "hostPattern", "hostPattern": "^git\\.example\\.com$" }
  ]
}
```

**Cause 1: no `skills-dir` entry.** Once `strictKnownMarketplaces` is set, skills-directory plugins load only if the array contains `{"source": "skills-dir"}`. The configuration above lacks it. Add the entry:

```json
{
  "strictKnownMarketplaces": [
    { "source": "github", "repo": "your-org/*" },
    { "source": "hostPattern", "hostPattern": "^git\\.example\\.com$" },
    { "source": "skills-dir" }
  ]
}
```

**Cause 2: `strictPluginOnlyCustomization`.** When that setting locks any customization type, skills-directory plugins stop loading regardless of the `skills-dir` entry. Adding the entry does not restore them in this case.

**A fix that doesn't work.** Placing `skills-dir` in `extraKnownMarketplaces` fails, since it isn't a place to fetch from. It is one of four values valid only in `strictKnownMarketplaces` and `blockedMarketplaces`. The others are `hostPattern`, `pathPattern`, and the `owner/*` form of `repo`, which needs Claude Code v2.1.223 or later. The two pattern types hold regular expressions, and Claude Code tests a source against them before fetching from it.